# Troubleshooting: Compliance API remote session messages

These entries apply to the Compliance API call that retrieves a remote session's transcript, `GET /v1/compliance/apps/sessions/remote/{claude_remote_session_id}/messages`.

**The request returns 400.**
A malformed session identifier produces this status. Check that the value in the path is a remote session identifier of the form `cse_...`.

**The request returns 404 for a well-formed identifier.**
Three situations lead here. The session may still be `pending`, it may have been deleted, or it may sit outside the organizations that your key may read.

**The request returns 403 and retries keep failing.**
Look in `error.details` for the `error_code` `organization_compliance_restricted`. It means that compliance settings do not allow remote sessions to be read through the Compliance API. The settings can belong to the session's organization or to the key's own organization, so consider both. A retry will not succeed until those settings change.

**The user's email address is null.**
This is expected. The response embeds metadata under `session` beside the `data` array, but `session.user.email_address` and `session.started_by_user` are never populated here. The remote sessions list endpoint supplies both.

**A tool block still has `truncated: true` after passing `-1`.**
The value `-1` for `tool_use_input_max_bytes` or `tool_result_max_bytes` requests the server maximum, and that maximum still applies. Separately, a `tool_use` or `tool_result` block is flagged `truncated` when its arguments or result are withheld, whatever limit the request sets. No byte limit brings withheld content back.

**A tool result seems to be missing items.**
The `content` array of a `tool_result` block holds only text items. Items of any other type are omitted.